`user.interrupt` sent to a Claude Managed Agents session whose threads are all paused at the budget cap is accepted without effect. In the TypeScript SDK the call looks like this:

```ts
await client.beta.sessions.events.send(sessionId, {
  events: [{ type: 'user.interrupt' }],
});
```

In that state the event is never persisted and does not show up in the event list. It also ends no open dynamic workflow run, since the budget has already paused those runs. Raise or remove the budget to continue.